Large tool outputs can stay out of Claude's context window when code handles them first, by filtering them, aggregating them, or saving them to files, so that the final output alone reaches the model. Several tool calls can also run within a single code execution with no re-sampling of the model between them, which lowers latency. Both effects come from programmatic tool calling, the Claude API feature in which Claude calls tools from code it writes.